**What to check before restricting upstreams by team**

Before limiting a Claude apps gateway upstream to certain teams, confirm that each gateway replica, not just some of them, runs Claude Code v2.1.314 or a later release. The choice of provider needs no such check, because team restriction is available on all of them. An upstream is one of the inference destinations in `gateway.yaml`, and the setting these conditions apply to is its `groups` key, a list of identity provider group names.